Operators of Claude Code self-hosted runners have three timing figures to plan around from version 2.1.345. A liveness probe needs two minutes or more, because on-demand runners keep attempting to register and leave `/healthz` unanswered in the meantime. Stopping a runner needs at least 110 seconds. A session can be held for as long as 15 minutes by a slow push. The last two figures come from the change to `--push-outcome-on-release`.